**Q: I came across something called marketing-monday on GitHub. What is it, and what do I get out of it?**

It is a skill in Anthropic's Small Business plugin, which lives in the anthropics/knowledge-work-plugins repository. A skill here is a set of workflow instructions that Claude follows. This one delivers a weekly growth briefing as a single merged page. The page covers whether the growth engine is working, what customers are saying in public and in private, what competitors actually changed, and the three growth actions worth taking this week. In Claude Code, you get the skill by installing the plugin:

```bash
claude plugin marketplace add anthropics/knowledge-work-plugins
claude plugin install small-business@knowledge-work-plugins
```